**Q: I keep my books in MYOB and just started using Claude. Is there some way to ask Claude how the business is doing without switching apps?**

Yes. The Claude plugin marketplace has a listing called MYOB, and its stated purpose is to help you understand your MYOB business finances with Claude. The idea is that you see how your business is performing directly from a Claude conversation. The listing presents this as a way to make MYOB "a native part of your AI workflow," and it carries an Add to Claude link. One condition to keep in mind: the listing notes that the feature is currently in beta.